**Annotated walkthrough: one turn with a test-running custom tool in Go**

An agent on Claude Managed Agents has a custom tool that runs a test suite on your machine. The program below uses the Go SDK's beta session tool runner, which executes allowed custom tool calls and sends back the results. `followSession` is an event loop that you write, and `runTests` is the tool.

```go
runCtx, stop := context.WithCancel(ctx) // 1
go func() {
    defer stop()
    followSession(runCtx) // 2
}()

runner := client.Beta.Sessions.Events.NewToolRunner(runCtx, session.ID, anthropic.SessionToolRunnerOptions{ // 3
    Tools:   []anthropic.BetaTool{runTests},
    MaxIdle: anthropic.Ptr(time.Duration(0)),
})
defer runner.Close()
for _, err := range runner.All() { // 4
    if err != nil && !errors.Is(err, anthropic.ErrSessionTerminated) {
        panic(err)
    }
}
```

At mark 1 the program derives a cancellable context that the loop and the runner share.

Mark 2 starts the loop in a goroutine. It opens the event stream, sends the `user.message` and prints the agent's text. If the test call is paused with the permission `ask`, the loop's `ask` branch confirms or denies it. The loop does not run the tests itself, since that is the runner's work.

Mark 3 creates the runner from `runCtx`, the session ID and the options, and defers `runner.Close()`.

Ranging over `runner.All()` at mark 4 drives the runner. An error matching `anthropic.ErrSessionTerminated` is tolerated, and any other error ends the program.

Once the turn is over, `followSession` returns, the deferred `stop()` fires and the runner stops. Because that return ends the runner, the loop must reconnect after a dropped stream rather than exit. Use the latest SDK, since an older runner can run a denied call.